Who decides whether Claude Code prompts before running a sandboxed shell command? A platform team can leave that decision to the normal permission flow, meaning the allow rules and the current permission mode. Relying on the default is unsafe here, since it varies from one Claude Code version to another, and an unpinned value is open to change by a repository's settings. The remedy is to fix the value in managed settings, which project files can't override, by writing `"autoAllowBashIfSandboxed": false` inside the `sandbox` object.